Two Anthropic organizations can't hold a link to the same cloud account at once, since each account links to a single organization at a time. If an Azure subscription, AWS account, or Google Cloud project used with Claude ends up linked to the wrong organization, the customer has no way to transfer or detach it alone. Anthropic is the only party able to move or unlink a linked cloud account.